# Field reference: tool calls and results in Inference hooks frames

With Inference hooks (Claude Enterprise organizations only), Anthropic posts the conversation to your AI security server in a `messages` array. Each entry has a `role`, either `user` or `assistant`, and a `content` array. A block's `type` is `text`, `tool_use`, `tool_result` or `attachment`. This reference covers the two tool types.

## `tool_use`: the call

- `id` is the identifier that the result points back to.
- `tool_name` names the tool.
- `input` holds the arguments the model passed.
- `tool_info` is an object stating who runs or provides the tool. It appears only on a tool call frame, the frame sent before tool calls run. Other frames omit the key, and it is never `null`.

## `tool_result`: the output

- `tool_use_id` equals the `id` of the call it answers.
- `tool_name` repeats the tool's name, so a policy can act on tool identity without searching earlier blocks.
- `content` is the output as text, with multiple parts joined by newlines. Placeholder markers stand in for binary parts such as images, and raw bytes are never sent.
- `is_error` says whether the call failed.

There is no separate role for results. They sit under `user`, as in the public Messages API content model.

## Index results as lists

An application using async tools can answer a call immediately and deliver the tool's output after the conversation has moved on. Both arrive as `tool_result` blocks, so one `tool_use_id` can occur several times. This Python function keeps all of them:

```python
def results_by_call(frame):
    index = {}
    for message in frame["messages"]:
        for block in message["content"]:
            if block["type"] == "tool_result":
                index.setdefault(block.get("tool_use_id"), []).append(block)
    return index
```

A dictionary holding one block per ID would overwrite the earlier result.